Mei builds mobile games as a freelancer and works in Claude Code most days. During a long debugging session she turns on the quicker setting, then wonders which model is now answering her, since she never picked one for it.

The command she typed was this:

```
/fast
```

As of Anthropic's changelog entry of May 28, 2026, `/fast` in Claude Code runs on Claude Opus 4.8 by default. The change came with the announcement that fast mode supports Opus 4.8, running that model at 2.5 times its normal speed. So with the default in place, the model behind Mei's `/fast` session is Opus 4.8.

The same entry was labeled Beta and called fast mode for Opus 4.8 a research preview. It listed the price as $10 per million input tokens and $50 per million output tokens.